**How Claude learns where to register an issuer**

Claude finds the address of a connector's setup endpoint in the token response. During express admin setup, which lets a customer administrator turn on Enterprise Managed Auth (Claude Team and Enterprise plans) through one consent screen, Claude trades its authorization code for an access token. The connector's reply has to name the endpoint alongside the usual token fields and leave out any refresh token.

```json
{
  "access_token": "setup-access-token",
  "token_type": "Bearer",
  "expires_in": 300,
  "scope": "ema_issuer:manage",
  "ema_setup_endpoint": "https://auth.example.com/ema/trusted-issuer"
}
```

The field carrying that address, an `https` URL on the issuer's, token endpoint's, or MCP server's origin, is `ema_setup_endpoint`.